The customer-inquiry-intake skill of Anthropic's Claude for Manufacturing plugin tells Claude never to average a quantity range or a set of price breaks. Its reasoning is that setup cost amortizes across quantity, meaning it is spread over the units ordered. That is why unit price drops with volume and why quantity breaks exist at all. The skill's example is that averaging 100, 500 and 1,000 into 533 destroys the thing the downstream `quote-build` skill is for.